**What comes back after I create a Claude Tag Bundle credential, and can I tell whether it has been used?**

The Claude API's beta Create Bundle Credential endpoint responds with an object whose `type` is `"bundle_credential"` and whose `id` begins with `apc_`. It also carries `bundle_id`, `display_name`, `allowed_hosts`, `path_prefixes`, `auth`, `read_only`, `created_at`, `updated_at` and `last_used_at`. The `auth` object has no secrets in it; a `bearer` credential lists the names of its headers without their values.

For usage, check `last_used_at`, the time the credential was last sent. It is null for a credential that has never been sent. Treat it as approximate, because it can lag behind the real last use.